**Cache expiry in Claude API prompt caching**

The Claude API prompt cache, with default settings, expires five minutes after the start of the most recent request that used it. Each read restarts the five minutes. If more than five minutes pass with no such request, the next request that uses the prefix writes it to the cache again. The prefix is the cached text, running from the start of the request through the block marked with `cache_control`.